**Google Calendar in the Claude Marketplace**

Among the listings in the Claude marketplace is one for Google Calendar, found at claude.com/marketplace/plugins/google-calendar. Its tagline reads "Manage your schedule and coordinate meetings effortlessly." A user adds it with the "Add to Claude" button, which connects Google Calendar to Claude for three broad purposes: viewing a schedule, managing events and coordinating meetings.

Once the calendar is connected, Claude can both look things up and make changes. On the lookup side, it can search the calendar for events, check the user's availability and find free time slots. On the side of changes, it can create events, update them and respond to invitations. It can also help the user prepare for meetings.

The listing names five situations in which it considers the connection useful. The first is understanding what's coming up. The second is scheduling new meetings by finding mutual availability, meaning a time at which the people involved are all free. The third is managing the calendar by creating or updating events, and the fourth is coordinating schedules across multiple people. The fifth is meeting preparation, which the listing ties to reviewing attendee lists and details.

Several of these uses involve other people as well as the user. Mutual availability, schedules across multiple people and attendee lists all concern a group, which matches the listing's stated purpose of coordinating meetings alongside viewing a schedule and managing events.